A Claude user on a consumer plan like Free, Pro or Max who wants to know more about how data is retained and deleted has three places to look. Broader information on retention and deletion is available in Anthropic's Trust Center and in the Privacy Policy. For the retention periods themselves, Anthropic directs people to its Privacy Center.